**Making citations of your own content easy to follow**

Citations that Claude produces for an application's own documents repeat the URL and heading that the application supplied, so their quality depends on that input. Links should be clear and permanent, and should follow one format everywhere in the application. Headings should describe the content accurately, as "Pricing Plans" does for a pricing page. Uniform formatting across results is recommended too. In the Claude API, these values are the required `source` and `title` fields of each `search_result` content block.